When hiring in Greenhouse reaches the offer step, Claude can create an offer or update an existing one. Approvals are covered too, since Claude can run approval flows and manage approver groups. According to the Claude marketplace, these abilities appear under "Offers and approvals" and come from the official Greenhouse MCP server, which connects Claude to a team's Greenhouse recruiting workspace.